**My project lives only on my laptop and isn't on GitHub. Am I locked out of Claude Code cloud sessions?**

There is a route that avoids GitHub. A Claude Code cloud session needs GitHub when it works on a GitHub repository, but the exception is starting from your terminal with the `--cloud` flag, which can bundle your local repo:

```bash
claude --cloud
```

You can also skip the cloud altogether. A local Claude Code session runs on your machine and has no GitHub requirement. The same is true of a local session with Remote Control, which runs on your machine too while letting you chat from claude.ai or the mobile app.